One or two sample listings come before any large edit to a catalog, so that staff can confirm the pattern. After confirmation the remaining listings are staged for approval in batches sized within the per-change item cap, with the number of batches announced. Extra problems spotted during the work stay out of the change and are raised as their own proposal. These are the bulk-fix instructions that the merchant agent's catalog-listings skill gives Claude in Anthropic's anthropics/commerce-agents repository.